**Q: New to this. Can I just start calling the Admin API to tag claude.ai projects, or does something have to be set up first?**

One step comes first. An organization owner creates a tag key in claude.ai. A tag key is a reporting category, and cost code is the example Anthropic gives. After the owner has created it, the Admin API for project tags can list the organization's tag keys, add values to a key, and set tags on projects. If you are not an organization owner yourself, you will need one to create the key. The API was announced on Dec 10, 2026 as a beta for eligible Claude Enterprise organizations.